Developers who reach Claude through a Claude apps gateway and work in VS Code do not have to open a terminal to sign in. Claude Code 2.1.316 (October 31, 2026) added the gateway sign-in inside the editor, and the place to do it is the Claude Code chat panel in VS Code.